**Are status updates on a slow tool free?**

*Hi all! I love that Claude can see interim output from my data export. I was going to push something every time the job emits an event, since it's only a tiny block, right?*

The block is small, but delivering it isn't free. With async tools on the Claude Messages API, every progress update (a late `tool_result` with `status: "running"`) costs a request and a response from Claude. No connection stays open for you to push events into.

Buffer the output that arrives between requests, and send it as one `tool_result` block. A message may hold only one result per call anyway. When joining several outputs, put a line break between the texts and use the `status` of the newest.